**What an Agent SDK export shows before any content option is set**

With OpenTelemetry export turned on and no content variables configured, a Claude Agent SDK agent reports how long steps took, which model served them, and which tools ran. Those three items sit on each span of the beta tracing signal. What the agent read or wrote is left out of the data. Including it takes a deliberate opt-in, such as `OTEL_LOG_USER_PROMPTS=1` for prompt text, and is appropriate only when the pipeline has approval to hold that data. This content-free default is described as structural telemetry.